`application/pdf` is the `media_type` that appears when the Claude API's web fetch tool retrieves a PDF. The file arrives in a document block whose `source` has `"type": "base64"`, and the `data` field holds the PDF as base64-encoded data rather than as readable text. This document block is the `content` field of the `web_fetch_result` object.

```json
{
  "type": "web_fetch_result",
  "url": "https://example.com/paper.pdf",
  "content": {
    "type": "document",
    "source": {
      "type": "base64",
      "media_type": "application/pdf",
      "data": "JVBERi0xLjQKJcOkw7zDtsOfCjIgMCBvYmo..."
    }
  },
  "retrieved_at": "2025-08-25T10:30:02Z"
}
```